The JWT app type in the Zoom Marketplace is deprecated for the Zoom REST API, according to the rest-api skill of the Zoom plugin in Anthropic's knowledge-work-plugins repository. The skill records two common forum asks on the move to Server-to-Server (S2S) OAuth: "How do I switch from JWT app type to S2S OAuth?" and "What is `grant_type=account_credentials` and `account_id`?" Both appear under the heading "Server-to-Server OAuth Migration" in its troubleshooting checklist.